`tags`, the Compliance API field that holds a Claude Enterprise chat's key-value tags, is never `null`. Its value is the empty object `{}` when the chat has no tags. It is also `{}` in cases such as a deleted chat (`deleted_at` is set), a chat whose organization isn't eligible for tags, and a chat that sits in a project. The project's tags never appear in this field. If the chat leaves the project, its own tags are returned again.